**Design note: storing and showing External Storage records in an admin tool**

Our internal tool lists the organization's External Storage, the beta Claude API objects (`BetaExternalStorage`) that represent buckets in our own cloud accounts. Four fields affect the design.

**Treat `id` as an opaque string.** IDs usually begin with `estrg_`, but a prefix check would reject valid values. Through Claude Platform on AWS, storage with `provider_config.type` equal to `aws` is identified by its bucket ARN, `arn:<partition>:s3:::<bucket_name>`, in which `<partition>` is the partition of the bucket's region. The column must accept both forms.

**Fall back when `display_name` is null.** The display name is an optional human-friendly label of 1 to 255 characters, and the API returns null when none was set. The tool shows the bucket name in that case:

```python
# storage is the parsed JSON of a BetaExternalStorage object
label = storage["display_name"] or storage["provider_config"]["bucket_name"]
```

**Make `setup_template_version` nullable.** The field records the version of Anthropic's setup template whose IAM role names the storage was found to use at activation. It is null when no version was recorded, which is the case for storage that hasn't been activated and for storage that isn't on S3. An empty cell on a Google Cloud row is expected.

**Raise no alerts from `healthy`.** The `available`, `active` and `draining` statuses carry `healthy` and `last_checked_at`. The first says whether the latest recorded check passed, and the second says when it ran, as an RFC 3339 timestamp. Because `healthy` can stay `true` after the bucket stops working, the tool displays the pair together as "last recorded check" and does not use them for monitoring.